**Seeing which Plugins exist in an organization**

For a view of the Plugins created under an organization on the Claude platform, whether they sit in members' personal plugin marketplaces or in marketplaces the organization itself owns, send `GET /v1/organizations/plugins`. Results arrive with the newest Plugin at the top. When the ID is already known, `GET /v1/organizations/plugins/{plugin_id}` fetches just that one. The beta organization Plugins API names these calls List Plugins and Get Plugin.